# Decision guide: cache TTL for Claude subscribers using Claude Code

The prompt cache TTL (time to live) sets how long a cached prefix survives without use. One hour rides out longer breaks, and five minutes has the lower cache write rate.

**You are within your plan's included usage.** No action is needed for the main conversation, since Claude Code already requests one hour for it. A small set of helper requests that Anthropic controls server-side also get the hour. Subagents, compaction, and other outside requests get five minutes.

**You passed the limit and work in short bursts.** Keep the default. Usage credits are billed, so Claude Code lowers the main conversation to five minutes to use the cheaper write rate.

**You passed the limit but leave sessions idle.** Choose the hour yourself. Set `promptCacheTtl` to `1h`, or set the environment variable `CLAUDE_CODE_PROMPT_CACHE_TTL=1h`. Either needs Claude Code v2.1.242 or later and recognizes only `5m` and `1h`.

**One subagent needs its own TTL.** Use the `cacheTtl` value in that subagent's `experimental` frontmatter field, available from v2.1.248. Don't rely on it for the hour after you pass the limit, because a `1h` there is ignored while your subscription is using usage credits.

**You want a single switch for both buckets.** `ENABLE_PROMPT_CACHING_1H=1` requests one hour for the main conversation and for everything else. It beats only the defaults, and it yields to `FORCE_PROMPT_CACHING_5M=1`, to a bucket's environment variable or setting, and to a subagent's `cacheTtl`.